**The `source`, `title` and `context` fields in Claude citations**

`source` is the only part of a `document` block that the Claude API citations feature can cite. Citations are pointers in a response to the passages that support a claim. The block's `title` and `context` fields are optional. Both are passed to the model, but neither is used as cited content. In this Messages API block, only the text in `data` is citable:

```json
{
  "type": "document",
  "source": {"type": "text", "media_type": "text/plain", "data": "The grass is green. The sky is blue."},
  "title": "My Document",
  "context": "This is a trustworthy document.",
  "citations": {"enabled": true}
}
```